A contracts manager who triages incoming customer paperwork for the legal team wants to know what every data addendum will be examined for, whoever sends it.

The dpa-review skill, in the privacy-legal plugin of Anthropic's claude-for-legal repository, walks every Data Processing Agreement (DPA) through nine core terms, clause by clause:

1. Roles
2. Processing scope
3. Subprocessors
4. Security measures
5. Breach notification
6. Audit rights
7. International transfers
8. Deletion/return
9. Liability

For each term the skill lists what to look for and the common fights. Seven of the terms map to a field in the team's DPA playbook, which holds the specific positions; roles and processing scope have no playbook field. The walk begins only after Claude has asked whether the data includes a federally regulated category, and the resulting memo is a draft for attorney review.